Priya runs a small tutoring platform and wrote a Linux bot to sit in on video lessons. The program starts, prints that it is joining, and then nothing happens: her "joined" message never appears. Her main function ends in `while (running) { sleep(); }`.

That loop is the cause. The "Session Join Pattern" example for the Zoom Video SDK on Linux, part of the partner-built Zoom plugin in the anthropics/knowledge-work-plugins repository, warns that the SDK internally uses Qt/GLib to dispatch events. A sleep loop never dispatches them, so callbacks such as `onSessionJoin` never fire. The bot must run a GLib main loop in its place:

```cpp
#include <glib.h>

static GMainLoop* g_loop = nullptr;

g_loop = g_main_loop_new(NULL, FALSE);
g_main_loop_run(g_loop);  // Blocks here, SDK events dispatch on this thread
g_main_loop_unref(g_loop);
```